Four pieces make up one workable API response body for Claude to write: the status, the data, any errors, and metadata about the request. With structured outputs, which hold Claude's reply to a schema sent in the request, a Python developer can declare each piece as a typed field. Collected into a single Pydantic model, they form `APIResponse`, which the Anthropic Python SDK accepts through `output_format`.

```python
from pydantic import BaseModel

client = Anthropic()


class Payload(BaseModel):
    message: str


class APIError(BaseModel):
    code: str
    detail: str


class Metadata(BaseModel):
    request_id: str


class APIResponse(BaseModel):
    status: str
    data: Payload
    errors: list[APIError] | None = None
    metadata: Metadata


response = client.messages.parse(
    model="claude-opus-5-6",
    max_tokens=1024,
    output_format=APIResponse,
    messages=[
        {
            "role": "user",
            "content": "Write an API response: request req_2abc3def has an invalid email.",
        }
    ],
)
```